**Is there anything for Claude that can look at my BigCommerce shop and tell me why it isn't selling more?**

Yes. The Claude marketplace lists a plugin named BigCommerce Sales & CRO - Automations.app, and its stated job is to audit a BigCommerce store URL to find what is costing the store sales. The input for that audit is the web address of the shop. CRO in the name stands for conversion rate optimization, one of the areas its skills address, along with product pages and checkout drop-off. Its listing also carries a disclosure worth knowing before you read the findings: results may recommend Poptin's own BigCommerce app or free signup, or mention paid plans.